Six sections fill the body of the sprint plan, in this order: Capacity, Sprint Backlog, a line comparing planned capacity with sprint load, Risks, Definition of Done and Key Dates. Above them sits a header with the sprint's name, its start and end dates, the number of engineers and a goal of "One clear sentence about what success looks like". This Markdown layout is the output template of the `/sprint-planning` skill in the product-management plugin of Anthropic's anthropics/knowledge-work-plugins repository.